A general counsel at a mid-sized manufacturer has a contract dispute coming up and no law firm on retainer that has handled one like it. She would rather hear from other company lawyers about whom they would hire than start from a list of firm names.

TopCounsel by The L Suite, a plugin listed in the Claude marketplace, is built for this kind of question. Its listing summarizes it as "Outside Counsel recommendations from Inhouse Counsel." Outside counsel are lawyers a company hires from beyond its own staff, while in-house counsel are the lawyers it employs. The plugin helps a user find the right outside counsel for a specific matter, drawing on insights and rankings from The L Suite. To get it, she opens the TopCounsel page in the Claude marketplace and chooses "Add to Claude."